**Order of operations in `run_loop` for a response with tool calls**

`run_loop`, Anthropic's Python loop for Claude async tools on the Messages API, processes tool calls in six steps:

1. Compute the hold limit, the longest time a `wait` call stays unanswered.
2. Collect late results from background calls with `take_finished(limit)`.
3. Answer the calls that aren't `wait`.
4. Answer the `wait` calls, after every new call has started.
5. Store the response.
6. Store first results, then late results.

```python
add_response(response.content)
add_results([*first_results, *late_results])
```

The response enters the history only when each of its calls has a result, so an error during a hold can't leave a call unanswered.